Running `ant auth login` starts an OAuth flow in the browser against the Claude Console. The credentials that result from this flow are saved locally, and from then on the `ant` CLI, which gives terminal access to the Claude API, uses them when it calls the API.

```bash
ant auth login
```

This flow is browser-based, and the CLI has other options for hosts that lack a browser.